`claude --worktree <name> --resume <session-id>` returns you to a Claude Code worktree you kept at exit. A worktree is a separate working directory with its own branch. Run the command from the main checkout, and use the session ID that was printed when you exited:

```bash
claude --worktree <name> --resume <session-id>
```

For `<name>`, type the worktree's folder name under `.claude/worktrees/`, putting `/` in place of any `+` in that folder name.